**Imprecise coordinates for small elements from Claude**

A tiny UI component or form field in a large image may come back from Claude with a loosely fitting box. Downscaling is the cause: precision on small elements drops when the image shrinks. The Claude API leaves two remedies. A high-resolution-tier model accepts up to 2,576 px per edge and 4,784 visual tokens, against 1,568 px and 1,568 tokens on the standard tier. Otherwise, send just the area around the target and add that area's top-left position to each returned point, which is the crop-and-offset method.